Aisha writes a nightly inventory job for a retail chain. Her script asks the Claude API for the organization's webhook endpoints and always gets exactly 20 back, although she expects about 60. She tried passing a zero in the hope that it meant "everything", and the count did not change.

The page size of the beta call `GET /v1/organizations/webhooks` is set by the optional `limit` query parameter. It accepts values from `0` to `100`. Zero is the default, and it stands for 20 items, which explains both of her results. Asking for the maximum would fit her 60 endpoints on one page:

```bash
curl "https://api.anthropic.com/v1/organizations/webhooks?limit=100" \
    -H 'anthropic-beta: webhooks-2026-10-07' \
    -H "Authorization: Bearer $ANTHROPIC_API_KEY"
```

The beta header is mandatory, and Anthropic must have turned organization webhook endpoints on for her organization.